**Q: Which kind of audit log do message calls and file uploads fall under on Claude Models on Google Cloud (Anthropic managed)? I assumed anything that creates or deletes is admin activity.**

That assumption doesn't hold here. The `claude.googleapis.com` service has two audit log types, Data Access and Admin Activity, and a route's type is Data Access unless it is documented otherwise.

The Messages, Message batches, Models, Files and Skills routes all follow that default. So `POST /v1/messages`, `POST /v1/files` and `DELETE /v1/files/{file_id}` have the Data Access type even though they create or delete something, and so does a read such as `GET /v1/models`. Data Access logs are something you turn on, so check that setting if you want to audit calls to these routes.